Server tool and client tool are labels that tell a Claude API developer where a tool's code executes, which is the primary way tools differ. A server tool runs on Anthropic's infrastructure; `web_search`, `web_fetch`, `code_execution` and `tool_search` belong to this group. A client tool runs inside the developer's application. That group holds every user-defined tool, plus tools whose schemas Anthropic defines, such as `bash` and `text_editor`.